**Q: If children use our product built on Anthropic's API, who is on the hook for laws like COPPA, Anthropic or us?**

Your organization is. Anthropic's guidelines for organizations serving minors place the responsibility for complying with all applicable child safety and data privacy regulations on the organization that offers the product. COPPA, the Children's Online Privacy Protection Act in the United States, is named as one example of such a regulation, so it is not necessarily the only one to consider. The responsibility covers every child safety and data privacy regulation that applies to you. Your compliance should also be clearly stated on your website or similar public-facing documentation.